**I've sent plenty of PRs elsewhere, but this is my first to Claude Quickstarts. How does their template want me to report how I checked my work?**

It asks for a written account and gives you three boxes to tick. The pull request template of the anthropics/claude-quickstarts GitHub repository, stored at `.github/pull_request_template.md`, has a Testing section that looks like this:

```markdown
## Testing
<!-- Describe the testing you've done -->
- [ ] Added/updated unit tests
- [ ] Tested manually
- [ ] Verified in development environment
```

The comment under the heading prompts you to describe the testing you've done. Below it, the checkboxes let you record that you added or updated unit tests, that you tested the change manually, or that you verified it in a development environment.